Replay protection for tokens from a federation issuer is on by default in the Anthropic Terraform provider: the jwt-bearer exchange treats each JTI as single-use. The protection covers only assertions that include a `jti` claim, so tokens lacking that claim still get accepted and are not checked for single use. The switch that controls this on the `anthropic_federation_issuer` resource is the optional boolean `check_jti`, which is true unless set otherwise.

```terraform
resource "anthropic_federation_issuer" "example_federation_issuer" {
  issuer_url = "https://token.actions.githubusercontent.com"
  name       = "github-actions"
  check_jti  = false
}
```